Model choice in an app built on Claude determines two things at once: the quality of the output and the cost of producing it. Each Claude model has different trade-offs, so neither extreme is a safe default. An app that always calls the smartest model can run up a surprisingly high API bill. An app that always calls the cheapest model may get output that doesn't hold up. The available tiers are Claude Fable, Claude Opus, Claude Sonnet and Claude Haiku.